**Newer versions normally keep everything the old one had, so bumping Mythos 5.1 to 5.2 on Amazon Bedrock should keep async tools working, correct?**

Not on that platform. Amazon Bedrock lists Claude Mythos 5.1 for async tools (running results for slow tool calls on the Messages API) but doesn't list Claude Mythos 5.2. Claude Platform on AWS and Microsoft Foundry (hosted on Azure) don't list Claude Mythos 5.2 either.

The platforms that do support async tools with Claude Mythos 5.2 are the Claude API, Claude Models on Google Cloud (Anthropic managed and Google managed), Microsoft Foundry (hosted on Anthropic), and Amazon Bedrock (bedrock-runtime). That makes bedrock-runtime the only AWS option, and there the feature works through InvokeModel only, not Converse, and isn't available in AWS GovCloud.